**Q: I've worked with city data for years, and the hard part is always linking one dataset to another. What does Akil — New York City use to tie records together?**

According to its listing in the Claude plugin marketplace, Akil helps connect New York City public records using four kinds of keys: addresses, tax-lot IDs, districts, and source-specific identifiers, meaning identifiers particular to a given record source. The wording is "helps connect," which is Akil's own description. Those keys are applied to the public records that Akil brings into Claude, which cover properties and permits, public schools, city contracts and spending, organizations, and neighborhood context.